**I'm on Claude Pro and Fable normally runs on my usage credits. Can I try Fable 5.2 at launch without spending them?**

Yes, for one week. From the Claude Fable 5.2 launch on November 9, 2026 through November 16, 2026 at 11:59 pm PT, Pro plans and standard seats on Team plans have all Fable models (Fable 5.2, Fable 5.1, and Fable 5) included in their weekly usage limits. You can spend up to 50% of your weekly usage limits on Fable models at no extra cost, just as plans that include Fable can. Once you've used that 50%, or once the week is over, further Fable usage is billed to usage credits if you have them turned on.